A platform engineer has just forced a logout for a colleague whose workstation was acting strangely. Two minutes later the colleague reports that Claude Code in their terminal still answers, and the engineer wonders whether the call failed.

It probably did not. The Claude API's Sign Out User endpoint, `POST /v1/organizations/users/{user_id}/sign_out`, ends the OAuth tokens issued to the member for the calling organization, so apps such as Claude Code must sign in again. A token almost always stops working at once, but it can take up to an hour. The engineer should allow that hour before treating the leftover access as a failure. OAuth tokens that were not issued for this organization are not ended at all. The endpoint is in beta for Claude Enterprise organizations, and each request needs `anthropic-beta: admin-user-sign-out-2026-10-08`.